Hana's AI agent migrates an old codebase, and the job takes hours. Partway through, it runs out of room and loses track of decisions it made earlier. She has been restarting it with a hand-written summary pasted at the top.

The Claude Academy course "Give Claude the right context" closes its lessons with a module aimed at this problem: "Keep an agent inside its context window". Three lessons make it up. "Use tokens efficiently so your AI agent can finish long tasks" comes first. "Use server-side compaction to keep your AI agent working on long tasks" follows, relevant to the point where her agent stalls. "Use the memory tool to save details your AI agent needs later" concerns the decisions it forgets, and is the final lesson before the course quiz.